Marking an organization-owned plugin as `available` for one group in a Claude Enterprise organization takes one Python SDK call to the Plugins API, made with an Enterprise Admin API key that has `write:plugins`. Mind the argument order: the group ID (the target) comes first, and the plugin is named by keyword. The method is `installation_settings.update`, and it returns the resulting setting:

```python
client = anthropic.Anthropic()

setting = client.organization.plugins.installation_settings.update(
    "rbac_group_01F3xQqQzXyWvUtSrQpOnMlK",
    plugin_id="plugin_01Hq3vX8kZcN2mB7pR4tY9wL",
    installation_preference="available",
)
print(setting.installation_preference)
```